Granola, the AI notepad for meetings, is searched by the discover-brand skill of Tribe AI's Brand Voice plugin for Claude Cowork with queries for meetings related to "brand", "positioning" and "messaging". The skill filters recent meetings for customer-facing calls and looks for strategy sessions, brand planning meetings, meetings with key stakeholders such as marketing leads and executives, and recurring series such as weekly brand syncs. When Gong call transcripts are also available, it cross-references them with the Granola notes.